Engineers at an energy company finish their corporate login in the browser, yet the desktop app refuses to accept the result. Their login passes through a second company host before it returns to the app.

In Claude Desktop on 3P with Google Cloud's Agent Platform (formerly Vertex AI), Workforce Identity sign-in accepts the authorization URL's host as the referrer of the sign-in callback. Other hosts can be allowed through `additionalRedirectReferrerHosts`, a string attribute of the `inferenceVertexWorkforceOidc` object (since version 1.10628.0) that holds space-separated hostnames.

The administrator starts with the app log. If the app rejected the callback because of its referrer, the log names the rejected host, and he adds that hostname to the attribute. Two hosts would look like this:

```
sso.example.com login.example.com
```